**Briefing for engineering leads: design-space-explore, its safeguards and its measures**

*What it is.* `design-space-explore` is a skill in the Claude for Manufacturing plugin that applies changed parameters to an engineer's existing model and produces a batch of variants in Autodesk Fusion. It needs the desktop application with the document open. No connector currently reaches SolidWorks, Creo, NX or Inventor, so teams on those tools cannot use it. The plugin is a reference implementation, provided as is and not actively maintained.

*How the CAD connection is handled.* At Step 1, ahead of its first call, Claude reads `reference/cad-adapter.md`, which documents the backend behind the interface and the ways the connector behaves. One known failure is the connector replaying an earlier script, which shows up as unrequested geometry or as read-only calls failing with "cannot modify." In that case the skill stops and asks the user to restart Fusion.

*How the original is protected.* Claude loads `reference/adapt-prior-model.md` twice, at Step 4 and at Step 7. Following it, Claude opens the base model, saves a new copy, applies the parameter changes and verifies that the base has not changed. Because variants are new documents or clearly named configurations, the original has nothing to roll back.

*How it is measured.* The skill names configurations evaluated per program and design cycle time as its metrics. A larger count is still subject to approval: nothing generates until the engineer confirms the plan, and the skill notes that five parameters at five values already yields 3,125 combinations.